**Q: Our finance lead thinks somebody snoozed the org's spend limit, but I can't find a "snoozed" event in the Claude compliance feed. Where does it show up?**

Snoozes fall under `platform_spend_limit_updated`. That type records a change to an org-level limit's amount, a snooze of the limit, or the removal of a snooze. The Claude Compliance API's feed (`GET /v1/compliance/activities`) has these related types:

- `platform_spend_limit_created`: an org-level fixed-dollar spend limit was created.
- `platform_spend_limit_deleted`: an org-level limit was removed.
- `platform_spend_limit_alert_emails_updated`: the alert email addresses and role targets were updated.
- `platform_prepaid_credits_purchased`: prepaid credits were bought for the organization.

```http
GET /v1/compliance/activities?activity_types[]=platform_spend_limit_updated
```